`add_message()` extends the request parameters with another message in the Anthropic Rust SDK (beta), which is how a conversation with Claude continues. The first request passes `&params` by reference so the parameters remain usable. Calling `add_message()` twice then adds Claude's reply and the next user message, and `create(&params)` sends the longer conversation.

```rust
let reply = client.messages().create(&params).await?;
let params = params
    .add_message(reply)
    .add_message(MessageParam::user("Tell me more."));
let reply = client.messages().create(&params).await?;
```